A software company's security dashboard shows upload verdicts from sales staff chatting on claude.ai but very little from engineering. The developer who built it suspects a bug, since engineers work in Claude Code all day.

The gap matches the scope of file checks, the Inference hooks beta for Claude Enterprise organizations that sends upload details to an AI security server. Products and screens other than chats and projects aren't checked, or aren't always checked:

- Claude Code
- Cowork
- Cloud sessions, including a chat that continues as one
- The new version of projects
- The Files API
- Claude Tag
- Claude in Chrome

One related case is covered: project documents that Claude Code or Cowork on a member's computer writes while signed in with the member's account. The developer should label the dashboard as showing covered chat and project uploads, since quiet numbers from the listed products don't show that no files were used.